Thousands of requests, a large token count, and a cost of nothing: the finance lead at a translation agency's software arm suspects a bug on the Claude Console's User profiles page.

The figures are consistent if the customer paid for those requests through linked billing, part of the Claude Platform OAuth beta. **Your spend** measures what the app owner itself pays for a profile's requests, taken before Anthropic applies any credits. A request billed to the linked customer raises **Requests** and **Tokens** while leaving **Your spend** untouched.

The finance lead also can't use this page to learn the customer's side of the bill. It displays neither the amount the customer paid nor the customer's rates. Since credits come off later, **Your spend** is also a pre-credit number when compared with other records.